**Q: Rolling out the Claude Enterprise plan is basically an IT job, right? Do the technical configuration and we're finished?**

Technical setup is only the first part. The enterprise admin guide on Claude Academy describes a Claude Enterprise plan rollout in four phases:

1. Technical setup
2. Launch
3. Enablement
4. Scaling adoption

Three of the four phases come after the technical work, so a plan that ends at configuration leaves out the launch itself, the enablement of users, and the growth of adoption across the organization. The guide is the first item under "Start here" on Claude Academy's "Set up and govern Claude" page, which collects resources for admins.